**A colleague told me Lovable has had 600 million projects built on it. That seems like a lot. Is it right?**

No, your colleague has mixed up two numbers. Anthropic's case study on Lovable, the platform that turns plain-language app descriptions into software, reported that more than 50 million projects had been built there, at a rate of over 200,000 per day. The 600 million figure measures traffic: the apps that people built on Lovable drew more than 600 million visits a month. All three numbers are as reported when the case study was written.